Admins who want to control whether Claude Desktop users get chat and Claude Cowork combined in one message box have a console route and a configuration route. The configuration route sends a value through mobile device management (MDM) or a bootstrap server, and the setting it uses is `desktopHome`. For the console route, the Enterprise Admin Console has a switch named after the feature itself: Unified Claude.